**Which permissions does someone need to ask for higher limits on Claude Platform on AWS?** *I manage IAM for our account and want to set up our platform lead correctly.*

Your lead needs access on two sides. In the Claude Console, they must hold the Admin role. In IAM, they need both of these actions:

- `ListAccountRateLimitIncreaseRequests`
- `CreateAccountRateLimitIncreaseRequest`

With the role and both actions in place, they go to the **Rate limits** page in the Claude Console and use **Request higher limits**. On Claude Platform on AWS, that is the name of the button, and it serves requests for higher rate limits as well as for a higher monthly spend cap. The IAM actions alone are not enough without the Admin role.